An app that needs to manage a sub account's phone number detail in Zoom's "Number Management" uses the classic OAuth scope `number_management_numbers:write:master`. That mapping comes from `skills/oauth/references/classic-scopes.md` in the partner-built Zoom plugin for Claude (anthropics/knowledge-work-plugins), a plugin for planning, building and debugging Zoom integrations. A developer looking in that file for the endpoints the scope unlocks will find none named, because no associated APIs are given for it.